`pinterest-ads-audience-placement` belongs to Pinterest Ads Optimizer - Automations.app, a Claude marketplace plugin made up of 12 read-only Pinterest Ads skills. The listing on claude.com says that this skill diagnoses two things, Pinterest audience performance and Pinterest placement performance. The basis for its diagnosis is comparable ad group reporting.